Before running any unfamiliar command on his machine, Kwame, a civil engineer, wants to know exactly what it will put on disk. He is starting a new skill, a package of instructions and resources for Claude, and has reached this command in the skill-creator guide from the plugin-dev plugin (anthropics/claude-plugins-official):

```bash
scripts/init_skill.py <skill-name> --path <output-directory>
```

The guide lists four things that `init_skill.py` does. It creates the skill directory at the specified path. It generates a SKILL.md template with proper frontmatter (the YAML metadata that holds `name` and `description`) and TODO placeholders. It creates the example resource directories `scripts/`, `references/` and `assets/`. It adds example files in each directory that can be customized or deleted.

What Kwame gets is a template to work from. After initialization, the guide says to customize or remove the generated SKILL.md and example files as needed.